A researcher studying team discussions printed the incoming Zoom data to his console. The spoken text and chat lines are readable, but the sound and picture messages look like long strings of letters and digits.

That difference is expected under the RTMS lifecycle guide in the partner-built Zoom plugin (anthropics/knowledge-work-plugins). RTMS streams meeting media over a media WebSocket. Audio (`msg_type` 14), video (15) and screen share (16) messages carry base64-encoded `content`, which must be decoded into a buffer and is then processed with `msg.user_name` and `msg.timestamp`. Transcript (17) and chat (18) messages hold text that is read straight from `msg.content`, next to `msg.user_name`.

```javascript
case 14:  // Audio
  const audioBuffer = Buffer.from(msg.content, 'base64');
  processAudio(audioBuffer, msg.user_name, msg.timestamp);
  break;

case 17:  // Transcript
  console.log(`${msg.user_name}: ${msg.content}`);
  break;
```

Video and screen share follow the audio pattern, and chat follows the transcript pattern.